**I assumed Claude Cowork does everything by taking over my screen. Is that how it works?**

No, the screen is the last resort. In Claude Cowork, Claude reaches for your plugins and integrations first. It falls back to the browser when needed, and it uses your screen only after those options. Anthropic's reason for this order is that a direct integration is faster and more precise than navigating through the screen. Direct screen interaction is called computer use, and it's in research preview. Plugins, the first option, bundle tools, knowledge and workflows into a single install.